Nadia's engineering group keeps everything in one big GitHub repository: a web app, scripts, and a small plugin for writing release notes. She's about to split the plugin into its own repository just to get it listed.

That isn't necessary. A repository submitted to Anthropic's directory doesn't have to be dedicated to the plugin. When she submits through the developer portal at claude.ai/directory/manage, she gives the plugin's folder as the plugin path, and the directory reads and scans only that folder.

Beforehand, from the folder that contains the plugin folder, she can catch formatting and structure problems:

```
claude plugin validate ./<plugin-folder>
```

Each plugin folder is its own submission, and the repository and folder can't be changed after submitting. The repository must be public before the listing goes live.